To keep a lab's literature-review agent alive, a graduate student restarts its conversation every hour and pastes in a handwritten recap. The agent, built on the Claude API, runs hundreds of paper searches, and the output of each one lingers in the history long after it was read.

Context editing on Claude Platform makes the restarts unnecessary for this problem. It removes old `tool_result` blocks, the blocks that hold each tool's output, from the conversation history once they have served their purpose. The same conversation carries on with the stale search results trimmed out.

The approach fits long conversations and agent loops in which early results are no longer relevant, as with searches that the agent has already worked through. It targets accumulated results, so a heavy set of upfront tool definitions calls for tool search instead or as well.